**Deploy on AWS plugin: what's powering it under the hood?**

Three MCP (Model Context Protocol) servers power Deploy on AWS, a plugin in the Claude plugin marketplace. Each server covers a different part of the work:

- `awsknowledge` handles architecture validation and AWS documentation.
- `awspricing` performs real-time cost calculations.
- `awsiac` supplies best practices for infrastructure as code, the approach of defining cloud resources in code.

So pricing is the job of `awspricing`, validation of an architecture belongs to `awsknowledge`, and guidance on infrastructure code comes from `awsiac`.